**I've got a plain HTML page and I'd rather skip npm. I heard Zoom's ready-made video UI can load from a CDN with a script tag. Is that right?**

Yes. The Zoom Video SDK UI Toolkit, Zoom's pre-built video chat interface, can be loaded from a CDN (content delivery network) with one stylesheet and one script. These URLs carry the version 2.3.5 in their path:

```html
<link rel="stylesheet" href="https://source.zoom.us/uitoolkit/2.3.5/videosdk-zoom-ui-toolkit.css" />
<script src="https://source.zoom.us/uitoolkit/2.3.5/videosdk-zoom-ui-toolkit.min.umd.js"></script>
<script>
  const uitoolkit = window.UIToolkit;
</script>
```

Once the script has loaded, you reach the toolkit through `window.UIToolkit`. The snippet above assigns it to a `uitoolkit` variable.